Before touching a project, a developer may want a list of everything that would stop working on Claude Sonnet 5.6. Claude can produce it with no edits:

```text
/claude-api list what breaks moving to claude-sonnet-5-6. Don’t edit code.
```

When the developer wants Claude to carry out the move on the existing project, the prompt asks for the migration itself:

```text
/claude-api migrate this project to claude-sonnet-5-6
```

Both prompts begin with the same command, `/claude-api`.